Month-end reconciliation at a museum audio-guide company turned up a mismatch. The app asked Claude for 200 tour scripts, and the spreadsheet assumed 200 charges, yet long scripts had paused and continued, and a few calls had been sent again.

The company uses Resumable Messages, a beta feature that continues a paused turn through further requests. Billing follows requests, not turns: the Claude API bills each request of the turn that it serves, and retries are included. A script that took one opening request, two resuming requests and one served retry is therefore four billed requests.

To fix the spreadsheet, record every served request of a turn and price it at the rates of the model in use, such as `claude-opus-5-5`. A deployment on a cloud platform should use that platform's cloud platform pricing instead.